The BlackRock Advisor Center connector for Claude, according to its marketplace listing, gives financial advisors four broad abilities: reviewing a portfolio, seeing what drives risk, evaluating concentration and cost, and exploring changes. The listing says those changes can span six kinds of investment, which it names as ETFs, mutual funds, individual bonds, SMAs, model portfolios, and alternatives.